**`usage` in a `BetaDream`**

`usage` is the object in a `BetaDream` that reports token counts for a dream, the asynchronous job in the Claude Dreams API that writes a reorganized memory store. It has four fields: `input_tokens`, `output_tokens`, `cache_creation_input_tokens` and `cache_read_input_tokens`. The Dreams API is in research preview, so the shape may change. In the example response, the `usage` object looks like this:

```json
{
  "cache_creation_input_tokens": 0,
  "cache_read_input_tokens": 0,
  "input_tokens": 0,
  "output_tokens": 0
}
```